**Q: Am I right that the synthesis step of the scientific-problem-selection skill has you prepare three different versions of your project pitch?**

That's correct. Skill 8 (Integration and Synthesis), part of the scientific-problem-selection skill in the Bio-Research plugin, prescribes three communication formats in its third phase. The first is a presentation of 3 slides delivered in 5 minutes. The second is a written summary that fits on 1 page. The third is an elevator pitch lasting 1 minute. All three later go into the Communication Materials document of the final project package.